**Comparison: middleware or a replacement HTTP client in the Anthropic SDKs?**

The Anthropic SDKs let you step into a request at two levels. Middleware is your code, run before a request is sent and after its response arrives, and it suits logging, custom retries and request annotation. The HTTP client sits below it and does the sending.

**The two combine.** Choosing a custom HTTP client costs you none of your middleware. Every registered middleware completes its outbound ("before") code, and the request is handed to the HTTP client afterward, whichever client that is.

**Where the replacement goes.** You set it while creating the SDK client.

| SDK | Setting |
| --- | --- |
| Python | `http_client` |
| TypeScript | `fetch` |
| Java | `ClientOptions.builder().httpClient()` |
| C# | `HttpClient` |
| Go | `option.WithHTTPClient()` |
| PHP | `requestOptions: ['transporter' => $httpClient]` |

Ruby has no row because its SDK is excluded from replacement. In Ruby, `Anthropic::Client.new` accepts a `proxy` option.

**What middleware observes with Managed Agents.** A middleware runs on the calls that your SDK client makes to the Managed Agents API. The model calls that an agent makes within its own loop are invisible to it, so a logging middleware produces no entries for them. This support is in beta. It covers all models on three platforms: the Claude API, Claude Platform on AWS and Claude Models on Google Cloud (Anthropic managed).